**Q: My Zoom App runs in the main client and in the meeting, and the two copies need to talk. I believe the message payload goes over as a JSON string. Do I have that right?**

Yes. The Communication APIs of the Zoom Apps SDK (`@zoom/appssdk`) consist of two methods in the API reference of the Zoom plugin for Claude. `zoomSdk.connect()` connects to other app instances, linking the main client and the meeting. `zoomSdk.postMessage(options)` takes a `payload`, which the reference passes as the string produced by `JSON.stringify(...)`.

```javascript
await zoomSdk.connect();
await zoomSdk.postMessage({ payload: JSON.stringify({ type: 'update', data: {...} }) });
```

Here `{...}` is a placeholder for your own data, and `connect()` is called with no arguments.